# Letter to a colleague starting a Claude Opus migration

You asked whether our Claude Opus 4.8 system prompt can go to Claude Opus 5 as it stands. I would audit it first, which means reading it for instructions written around an older model and removing them.

Anthropic reported an evaluation of this on August 8, 2026. It built 44 support tickets with deterministic grading and six system prompts. Each prompt was the same clean text plus one pattern common in prompts written for Claude Opus 4.8 and Claude Sonnet 4.6. Three cases were compared: the older model, the newer model on the same prompt, and the newer model after the audit.

The middle case is the one you are proposing. Claude Opus 5 on the unchanged prompts cost 36% more per ticket than Claude Opus 4.8 had, and accuracy did not move. After the audit, Claude Opus 5 cost 14% less than before it and resolved 97% of tickets correctly, up from 92%. The 95% confidence interval for that gain is 3 to 8 points.

The patterns did different kinds of damage on Claude Opus 5. Deleting "verify twice" took a third off the cost per ticket, and deleting "be maximally thorough" took off almost as much. Removing a retired thinking setting, contradictory rules, or a hand-rolled scratchpad each brought back 7 to 11 points of accuracy.

Please don't promise the same accuracy gain to the team that runs Sonnet. For Claude Sonnet 4.6 to Claude Sonnet 5, the audit cut the cost per ticket by 14%, and the accuracy differences were within noise.